`McpClient` is a class in the `ModelContextProtocol.Client` namespace of the MCP C# SDK (`ModelContextProtocol`). The tools that it lists can be used directly with an `AnthropicClient` from the Anthropic C# SDK, once that client is exposed through the `IChatClient` interface. The result of `ListToolsAsync()` goes into `ChatOptions.Tools`, and the options go to `GetResponseAsync`.

```csharp
using Anthropic;
using Microsoft.Extensions.AI;
using ModelContextProtocol.Client;

AnthropicClient client = new();

IChatClient chatClient = client.AsIChatClient("claude-opus-5-6")
    .AsBuilder()
    .UseFunctionInvocation()
    .Build();

McpClient server = await McpClient.CreateAsync(
    new HttpClientTransport(new() { Endpoint = new("https://learn.microsoft.com/api/mcp") }));

ChatOptions options = new() { Tools = [.. await server.ListToolsAsync()] };

Console.WriteLine(await chatClient.GetResponseAsync("Tell me about IChatClient", options));
```